With a dozen Skills available and a request that concerns just one of them, Claude has no reason to read a dozen instruction files. It opens a `SKILL.md` only once that Skill turns out to be relevant, and it reads further files only as the need arises. What it does hold from startup, for all twelve, is each one's name and description. Those two items are the metadata of an Agent Skill, the sole portion that is pre-loaded.